The Enterprise Admin API key in `ANTHROPIC_API_KEY` authorizes calls that manage a Claude Tag Bundle's domain entries, the rules that allow or block hosts. It needs `read:claude_tag` to read entries and `write:claude_tag` to make changes. Beyond the general Claude Tag API prerequisites, you also need the Bundle's `capp_` ID, and the Bundle must be attached to each channel or workspace where its entries should apply. The API is in beta and restricted to Claude Enterprise organizations.